**Model by Model: How Claude's Abilities Changed Under Simple Harnesses**

An agent harness, the software scaffolding around a model, encodes assumptions about what Claude can't do by itself. Anthropic's April 2026 article on agent harness design argued that these assumptions go stale as Claude becomes more capable and should therefore be tested. It drew on co-founder Chris Olah's view that systems like Claude are grown more than built: researchers set conditions to direct growth, yet the structure or capabilities that emerge aren't always predictable. Anthropic reported the following results across model versions.

- **Claude 3.5 Sonnet, late 2024, coding.** The model scored 49% on SWE-bench Verified, state of the art at the time, using only a bash tool and a text editor tool for viewing, creating and editing files. Anthropic cited this in advising teams to use tools Claude understands well. Bash wasn't designed for building agents, but Claude knows it and gets better with it over time.
- **Sonnet 3.5, Pokémon with a memory folder.** A memory folder lets Claude write context to files and read them later. This model treated memory as a transcript of what non-player characters said. After 14,000 steps it had 31 files, two of them near-duplicates about caterpillar Pokémon, and was still in the second town.
- **Sonnet 4.5, compaction.** Compaction lets Claude summarize its past context to maintain continuity on long-horizon tasks. On BrowseComp, an agentic search task, the score stayed flat at 43% regardless of the compaction budget.
- **Opus 4.5, compaction.** With the same setup, the score scaled to 68%.
- **Opus 4.6, compaction and Pokémon.** It reached 84% on BrowseComp with that setup. In Pokémon, at the same 14,000 steps, it had three gym badges, 10 files organized into directories, and a learnings file distilled from its own failures.